Everyone in Kofi's marketing department uses AI, but each person does so alone, in private chats that nobody else sees. As head of the department, he wonders what would change if people and AI agents worked together as a group, and what his staff would need before trying it.

Claude Academy describes this change as moving from single-player to multiplayer AI, and it has a course on the subject: "Building effective human-agent teams (beta)". The course explores the benefits of that move and teaches how to prepare a team for the shift. It consists of 5 lessons and 1 quiz and takes 45 minutes, and it is marked as beta. Kofi can find it by title at academy.claude.com/all and take it before raising the idea at his next team meeting.